**Q: I have a pile of sublease agreements and want Claude to find the right one and answer questions from it. Is there a worked pattern I can copy?**

Yes. The Claude Cookbook guide "Summarization with Claude" (published August 7, 2024) implements a Retrieval-Augmented Generation (RAG) approach called Summary Indexed Documents as a Python class, `LegalSummaryIndexedDocuments`. It works in four steps: `add_document(doc_id, content)` stores each document, `generate_summaries()` summarizes all of them, `rank_documents(query)` scores those summaries against a question, and `extract_relevant_clauses(doc_id, query)` answers from the top-ranked document. Summary generation is meant to run at ingestion, when documents come in.

```python
lsid = LegalSummaryIndexedDocuments(client=client)
lsid.add_document("doc1", document1)
lsid.add_document("doc2", document2)
lsid.generate_summaries()  # at ingestion

legal_query = "What contract is for the sublessor Apex Innovations, LLC?"
ranked_results = lsid.rank_documents(legal_query)
top_doc_id = ranked_results[0][0]
relevant_clauses = lsid.extract_relevant_clauses(top_doc_id, legal_query)
```